Batch requests to the Claude API can use any server tool. A server tool is one that the API executes itself, such as web search, web fetch or code execution. Three workloads come up often with batches: adding information from the web to a dataset, verifying a large collection of documents against current sources, and running analysis code across many files.